Outbound traffic from the lab network at a ceramics manufacturer is blocked unless someone asks for an exception. A developer there has the release files for a kiln-schedule agent's local server, has written the secrets file, and wants to know which exceptions to request before the first start.

One command builds and starts the development stack of self-hosted Claude Managed Agents. It runs from the `compose` directory of the extracted release archive:

```bash
docker compose up --build -d
```

Having the archive on disk isn't enough for that first build, which pulls from three outside places: Docker Hub, the Alpine package repositories and GitHub releases. The developer asks the network team to allow all three from the Docker host and then runs the command. Afterward, `docker compose logs -f cma-server` shows the server's log as it comes up.